A web developer changed a few lines of a file in the **Code** tab, forgot to save, quit the app, and left for a three-week holiday. On her return the change is missing, although an unsaved change had come back after a quit once before. Both outcomes match how Claude Desktop on third-party (3P) works in version 19.28495.1 or later. The `Local Storage/` folder in the application-data directory can hold the text of a file that was edited in the **Code** tab and not saved, which lets the edit survive a quit. Such an edit expires after 14 days, and the app deletes it the next time it starts. Her three weeks passed that limit. Before a long absence, she should save the file.